**An agent that must call a tool, moved to Claude Opus 5.6**

Picture a refactoring agent whose requests insist that Claude invoke a tool rather than leaving the choice to the model. After its model ID is changed to `claude-opus-5-6`, those requests may fail with status 400. The setting to suspect is forced tool use, which is among the request options Claude Opus 5.6 can reject in this way. Details are given under "Request requirements" in the model's migration guide on Claude Platform.